Scaling up before harvest season, a vineyard management startup raised the pod count of the stack that links Claude to its field records. The newest pod runs but never becomes Ready, and its log prints `relay authenticated` again and again.

A Claude Enterprise MCP tunnel accepts a maximum number of tunnel clients, the components that connect the stack to the tunnel. A client refused at that limit waits and repeats this line. The log line `relay reports this tunnel at capacity` confirms the cause.

The fix is to make room: stop a tunnel client that isn't needed, and stay below the tunnel maximum. On this Helm install, the team can lower `gateway.replicaCount` in `values.yaml` and apply the change. For a research preview tunnel in claude.ai, these steps apply only on release 3.0.0 or later.